**Does existing fast mode code need changing for Claude Opus 5.5?**

Developers whose code was written during the fast mode research preview do not have to edit their Claude Opus 5.5 requests. Anthropic ended the preview for that model and made the associated beta header unnecessary there, while noting that "nothing breaks if your code still sends it." Removing it from Opus 5.5 calls is therefore optional. The header in question is this one:

```
fast-mode-2026-02-01
```